**Q: Haven't settled on Zoom's Team Chat API or Chatbot API yet. Are there credentials I'll need either way, and where do I find them?**

Two credentials are used by both APIs: the app's Client ID and its Client Secret. According to the credentials table in the Zoom plugin's `build-zoom-team-chat-app` skill, both are found by opening your app in the Zoom Marketplace and going to App Credentials → Development. They apply whether the integration posts as a real user through the Team Chat API or as a bot through the Chatbot API. The table marks its other entries, the Account ID, Bot JID and Secret Token, as used by the Chatbot API.